**Q: Our prompts are huge, so I'm worried about the input side. How can I tell how many input tokens Claude fast mode will still accept?**

Read the response headers. Fast mode has its own rate limit, separate from standard limits, and the API reports the input portion in three headers:

* `anthropic-fast-input-tokens-remaining` gives the number of fast mode input tokens you have left.
* `anthropic-fast-input-tokens-limit` gives the ceiling, expressed as fast mode input tokens per minute.
* `anthropic-fast-input-tokens-reset` gives the time at which the input token limit resets.

Going over the fast mode limit returns a `429` error with a `retry-after` header. A healthy remaining count isn't a guarantee, though: fast mode's ramp limits can return `429` after a sharp rise in usage. On Claude Models on Google Cloud (Google managed), Google Cloud handles limits and quotas.